**I remember the Anthropic C# SDK repo having a wrapper script for its test suite, something like scripts/test. Am I remembering correctly?**

You are. The CONTRIBUTING.md file in anthropics/anthropic-sdk-csharp, the GitHub repository for the Anthropic SDK for C#, gives one command under "Running tests":

```sh
$ ./scripts/test
```

The guide shows it with no arguments. It follows the same pattern as the repository's other contributor commands: `./scripts/bootstrap` and `./scripts/build` install the required dependencies and build the SDK, while `./scripts/format` and `./scripts/lint` cover formatting and linting. On a fresh clone, the setup step in the guide is to run the bootstrap and build scripts.